Untagged vendors are common in QuickBooks, where many users never mark who is eligible for a 1099. The year-end workaround given to Claude is to widen the search to every vendor whose payment total is significant and hand the classification to the user or their accountant, with a remark in the output saying so. The tax-season-organizer skill in Anthropic's small-business plugin applies this step once few or no vendors turn up under "1099 eligible".